"<Site>: Operations Command Center" is the title of the dashboard that the `morning-plant-pulse` skill maintains in Anthropic's Claude for Manufacturing plugin. There is one per site, created on the first run and updated in place on later runs. Its header reads "Updated [timestamp] · data as of [timestamp]", and its content is divided into two panels named Today and Trend.